Which ID goes into the follow-up check? A developer on a chess-lesson generator has a notice about her company's encryption key, and it holds three: one starting `whe_`, one `ekey_` and one `org_`.

The `ekey_` value is the right one. In organization webhooks on the Claude API (beta, header `webhooks-2026-10-07`), both `external_key.failed` and `external_key.recovered` put the customer-managed encryption key's ID in `data.id`. The Admin API calls that key an external key and validates it at `POST /v1/organizations/external_keys/{external_key_id}/validate`. For an event whose `data.id` is `ekey_011CZkZFr7KpXc4nMgSvQh3w`, the request is:

```http
POST /v1/organizations/external_keys/ekey_011CZkZFr7KpXc4nMgSvQh3w/validate
```

Order matters: her handler returns `2xx` for the event first and validates afterward, for a recovery as well as a failure. The call is authenticated with an Admin API key or an access token with the `org:admin` scope.